To look up which granular OAuth scope goes with a Zoom API endpoint, such as a Zoom Phone endpoint for call logs, call queues or carrier reseller numbers, the partner-built Zoom plugin for Claude carries an endpoint-to-scope mapping. The mapping cites Zoom's own developer documentation on granular OAuth scopes (https://developers.zoom.us/docs/integrations/oauth-scopes-granular/) and has separate Call Logs, Call Queues and Carrier Reseller tables under Zoom Phone. In the anthropics/knowledge-work-plugins repository it sits at `partner-built/zoom-plugin/skills/oauth/references/granular-scopes.md`.